Finding particular crypto transactions is harder when the records come from several exchanges and blockchains. A user can hand that job to an AI assistant, asking it to search and filter over every source, exchange and chain that has been connected. This is one of the abilities that the Claude marketplace listing gives for Summ, a connector to the crypto tax service of the same name.